**Building a Claude plugin for internal use**

Developers who build only for their own organization, with no plan to list publicly, face the same questions as those who publish: whether Claude needs an MCP connector, skills, commands, agents, or UI. What differs is delivery. The result doesn't go through the Claude directory, and it's distributed as a custom connector and an organization plugin.